**Q: We have the employment-legal plugin from Anthropic's claude-for-legal repo installed. Is there anything in it that will look over an offer letter before I send it?**

Yes, the hiring-review skill does that. It reviews an offer letter and any restrictive covenants in it, such as a non-compete, and it includes a jurisdiction check. You invoke it as `/hiring-review` and give it either the offer letter file or a description of the hire.

The skill is meant for requests like "review this offer", "can we use a non-compete here", "check this offer letter" or "hiring in [state]", and for cases where you attach an offer. As with the rest of the plugin, the result is a draft for attorney review, not a legal conclusion.